# Troubleshooting: 400 errors after switching the Claude API model to `claude-fable-5-2`

Several request settings are rejected by Claude Fable 5.2. Match your failing request against the four cases below.

**The request declares a `computer_20251124` tool.** Claude Fable 5.1 takes computer use in two forms: the `computer_toolset_20260801` toolset, and the older `computer_20251124` tool sent with the `computer-use-2025-11-24` beta header. Claude Fable 5.2 and Claude Mythos 5.2 support computer use through the toolset, and they answer the older tool with a 400 `invalid_request_error`. Migrate the integration to `computer_toolset_20260801`. Amazon Bedrock is the only exception. Both models accept the older tool there, and with the InvokeModel API you put `computer-use-2025-11-24` in the request body's `anthropic_beta` array.

**The advisor tool names another model.** The advisor tool is in beta. It pairs an executor model with an advisor model, and the advisor has to be at least as capable as the executor. When the executor is Claude Fable 5.2 or Claude Mythos 5.2, only `claude-fable-5-2` and `claude-mythos-5-2` qualify. Every other advisor, Claude Fable 5.1 and Claude Mythos 5.1 included, produces a 400 `invalid_request_error`.

**The `thinking` field sets a budget or switches thinking off.** On Claude Fable 5.2, adaptive thinking is always on. A 400 error follows from `{"type": "enabled"}` with `budget_tokens` and also from `{"type": "disabled"}`. Remove the field or send `{"type": "adaptive"}`, then control depth with the effort parameter.

**`tool_choice` forces a tool call.** Claude Fable 5.2 returns a 400 `invalid_request_error` for `{"type": "any"}` and for `{"type": "tool", "name": "..."}`. Send `{"type": "auto"}` instead.

This fragment of a Messages API request body has accepted values for the last two cases:

```json
{
  "model": "claude-fable-5-2",
  "thinking": {"type": "adaptive"},
  "tool_choice": {"type": "auto"}
}
```